A cleaning company's scheduler asks how many hours her team logged last pay period. Some staff clock in through the payroll system itself, others through a separate app, and a few are contractors.

Anthropic's small-business plugin has notes on Gusto's `list_time_records` that explain what comes back. The call takes the period's start and end dates. Its `source` field has to be read before any other field, because it decides where the data lives: `native` gives `shifts`, `third_party` gives `timesheets`, and `none` gives neither. For her mixed setup there is a catch. A company with both kinds of tracking gets back only the third-party records. Blank times for her contractors have an explanation too: the notes say contractor clock times come back null unless an admin entered them.